Rosa runs the infrastructure for a small podcast-hosting business by herself. Her remote MCP server lives on one host and her login service on another, both under her control, and she would like Claude to deal with a single address instead of two.

Claude's OAuth discovery allows that arrangement. A developer who controls both hosts can serve the MCP endpoint and the authorization server behind a single custom domain, provided the domain can route both `/.well-known/*`, where discovery metadata is served, and the MCP path. Rosa sets up one domain that routes both. This is an alternative and not a requirement, because the authorization server named in the protected resource metadata can also be on a different host. If users enter a new URL in Claude after the change, the metadata's `resource` field must equal that URL exactly, including any path.